A volunteer named Priya maintains the website for her rowing club. She wants an automated job to update dependencies, and she needs to know how the job proves who it is when it calls Anthropic.

The Claude Code Base Action, which runs Claude Code in GitHub Actions workflows, offers two static credentials for direct Anthropic API authentication. One is `anthropic_api_key`, an Anthropic API key, written as `anthropic_api_key: ${{ secrets.ANTHROPIC_API_KEY }}`. The alternative is `claude_code_oauth_token`, a Claude Code OAuth token. Priya has a token, so her step reads:

```yaml
- name: Run Claude Code with OAuth token
  uses: anthropics/claude-code-base-action@beta
  with:
    prompt: "Update dependencies"
    claude_args: '--allowedTools "Bash(git:*),Read,Glob,Grep"'
    claude_code_oauth_token: ${{ secrets.CLAUDE_CODE_OAUTH_TOKEN }}
```

Both inputs default to empty. Neither should be set alongside the action's workload identity federation inputs, because a static credential takes precedence and federation is then not used.